Kenji's gardening advice app was written to expect plain text from the Claude API. After he let Claude look things up online, the responses began arriving in several kinds of pieces, and he needs to know what each one is.

When Claude uses its built-in web search tool, the response contains several block types:

- Text blocks carry Claude's explanation of what it is doing.
- `ServerToolUseBlock` shows the exact search query Claude used.
- `WebSearchToolResultBlock` contains the search results.
- `WebSearchResultBlock` is one individual result, with a title and URL.
- Citation blocks hold text that supports Claude's statements.

Kenji can handle each type separately, since together they show what Claude searched for and which sources it found. The Web Search tool has to be enabled for the organization at https://platform.claude.com/settings/capabilities before use.